# How cache entries chain together in a Claude API conversation

A breakpoint in Claude API prompt caching is a position, set through `cache_control`, up to which the prompt is stored. A multi-turn conversation forms a chain of such entries, because a read can land only where some previous request wrote a breakpoint. One request writes an entry; the next one finds it and extends it.

Billing follows the chain. The write charge covers only the tokens past the highest cache hit, so a stable loop reads the accumulated conversation and writes just the last turn's addition. The response `usage` object then shows a recognizable signature:

| Field | Healthy value |
|---|---|
| `cache_read_input_tokens` | The entire prior prefix, larger with each turn |
| `cache_creation_input_tokens` | About the previous assistant output plus the new input, small beside the conversation |
| `input_tokens` | Only the tail after the last breakpoint |

The chain can break in two ways worth separating. In the first, content before the breakpoint changes. Reads fall, often to zero. Since reads are tied to previously written positions, the drop proves the break happened without revealing the spot, and a payload diff or cache diagnostics (where the platform has it) is needed to find it.

In the second, nothing changes at all. The search for an earlier entry is limited to a 20-block lookback window. When one turn appends more than 20 positions, the previous entry falls outside that window, and each request writes the whole conversation again even though the payloads are byte-identical. A run of parallel tool calls collapses to one position in this count. Diffing and cache diagnostics both show nothing here, so the shape of the turn is the evidence to examine.